A bare `{ "type": "agent_toolset_20260401" }` in Claude Managed Agents enables all eight built-in tools, `web_fetch` and `web_search` included. To begin with the web tools off, list both explicitly in `configs`, the array of per-tool overrides:

```json
{
  "type": "agent_toolset_20260401",
  "configs": [
    { "name": "web_fetch", "enabled": false },
    { "name": "web_search", "enabled": false }
  ]
}
```

Change an entry to `"enabled": true` only for a tool the job needs.